A market researcher named Tomás is comparing kitchen appliance makers. His work involves finding the relevant websites, opening their pages, moving through whole sites and pulling out details, and he wonders whether a single plugin for Claude covers that range of web tasks.

Clawifi, a plugin by ReARC Labs Inc. in the Claude marketplace, is described in terms that match his list. Its listing reads: "Agent-native internet gateway: search, fetch, scrape, crawl, map and extract web content through the hosted Clawifi API." That description names six operations on web content: searching, fetching, scraping, crawling, mapping and extracting. It also says how they are carried out, which is through the hosted Clawifi API. These capabilities are the listing's own claims about the plugin, and Tomás can read them at https://claude.com/marketplace/plugins/clawifi.